**Q: We run one service on the Messages API and another on Managed Agents. Same caching setup for both?**

No, prompt caching works differently in the two Claude products. The Messages API is opt-in: a request uses prompt caching when it includes `cache_control`, placed either at the top level or on individual content blocks. In Managed Agents, prompt caching is always on, so that service has nothing to enable. Managed Agents cache entries use a 5-minute lifetime by default, and the cache reads and writes show up in the session's usage, which is where to look when checking them. Of your two services, only the Messages API one needs a code change to start caching.